**Question:** Our team has a well-worn procedure for triaging bug reports, with a checklist and a few scripts. How would I hand that to Claude as a reusable package through the API?

**Answer:** Package it as a custom Skill. Agent Skills launched in beta (`skills-2025-10-02`) on October 16, 2025, and from that release developers could upload their own Skills to capture domain expertise and organizational workflows. A Skill is an organized folder of instructions, scripts and resources that Claude loads dynamically, so your checklist and scripts fit the format. Uploads went through the Skills API, whose endpoints sit under:

```
/v1/skills
```

The Create Skill API reference covers the upload call. One requirement came with the launch: Skills needed the code execution tool to be enabled, and that included custom ones.